**How can my Claude Code mod give chat bubbles one color in light mode and another in dark mode?**

Use message colors in the theme instead of fixed colors in the `style` object. In the theme that `makeColors` returns, add them to `inputs.light` and `inputs.dark`. The Claude Desktop app's Code tab then uses the set that matches the current mode.

- For the user's messages, `bg-user-message` colors the bubble and `text-user-message` colors the text.
- For Claude's replies, the keys are `bg-assistant-message` and `text-assistant-message`.

If your mod also passes a `style` object to `$.theme.set`, first remove `color` and `backgroundColor` from the matching `UserMessage` or `AssistantMessage` entry. Those two properties take precedence over message colors, so leaving them in overrides your per-mode values.